**Decision Guide: Which Role Handles Which AI Question in Retail**

Anthropic's Enterprise AI Transformation Guide for Retail associates different AI responsibilities with different roles. The cases below match common questions to those roles.

**If the question is which AI vendor to choose or what AI means for competition,** it falls under strategic decision-making, the training focus that the guide recommends for executive leadership. That group comprises the Chief Executive Officer, Chief Financial Officer, Chief Marketing Officer, Chief Operating Officer and Chief Merchandising Officer. Balancing innovation with brand integrity belongs to the same focus.

**If the question is whether AI is paying off,** executives should assess return on investment (ROI) in retail-specific terms. The guide's list is conversion rates, customer lifetime value, inventory efficiency and operational cost reduction.

**If the question is where AI has high value within one domain,** the guide points to middle management, meaning category managers, digital marketing leads, store directors and customer service managers. They bridge strategy and execution. Besides identifying use cases, they drive adoption while maintaining quality standards, measure impact, and supply feedback to improve AI accuracy.

**If the question is technical or crosses functions,** the membership of a center of excellence is relevant. This is a specialized team that sustains and expands AI capabilities, and the guide says it should include three kinds of members:
- System integration and data flows are the expertise of technical architects.
- Turning business needs into AI opportunities is the task of domain experts from each major function.
- Optimizing model performance and spotting emerging capabilities is the work of data scientists.